Ben's team cannot spare time for a migration until next quarter, and he worries that Google will upgrade their clusters before the agent sandboxes are ready.

A GKE maintenance exclusion keeps GKE from upgrading a cluster. It matters for self-hosted Claude Managed Agents sandboxes because each `cma-sandboxes` Helm release must move from the `v1alpha1` Agent Sandbox API to `v1beta1` before GKE 1.37.2-gke.1325000, and because Google warns that unmoved sandboxes can stop working after an upgrade to 1.36.3-gke.1767000 or later.

The kind of exclusion depends on the cluster's current version. "No minor upgrades" is enough on 1.35, and on 1.36 from 1.36.3-gke.1767000. A cluster on an earlier 1.36 patch, or on 1.37, needs "no upgrades", which lasts 90 days at most. Ben picks the first for his 1.35 cluster and the second for his early 1.36 cluster.